**From coordinates to five forecast periods in the TypeScript MCP weather server**

Turning a latitude and longitude into a forecast takes the example Model Context Protocol (MCP) weather server two calls to the NWS weather API. It begins by looking up grid point data at `${NWS_API_BASE}/points/{latitude},{longitude}` (the constant is the API's base URL), writing each coordinate with four decimals through `toFixed(4)`. That response contains the address of the forecast, which the server then requests. From the periods that come back, `rawPeriods.slice(0, 5)` keeps the next 5. This sequence is the handler of the TypeScript tool named `get_forecast`.